"Set global dial-in URL for a TSP user" is one of the Zoom Meeting API endpoints in the TSP group of the granular OAuth scopes reference, a file in the partner-built Zoom plugin of anthropics/knowledge-work-plugins. The reference pairs it with three scopes built on the resource name `tsp_settings`: the plain `tsp:update:tsp_settings`, along with `tsp:update:tsp_settings:admin` and `tsp:update:tsp_settings:master`.